An offer to build only locally, when you expected your React design system to appear on claude.ai as an artifact, means one of the publishing requirements isn't met. A statement that publishing isn't possible, or a closing message about being unable to reach standalone projects, points to the same cause. Correct the unmet requirement first. The retry belongs in a new Claude Code session, where you enter `/design-sync` once more.